Kwame in finance tracks Claude costs in a spreadsheet and emails department heads when a team seems to be running high. He has two questions for the administrator: what happens to an analyst who belongs to both the research group and the marketing group, and can the company set one ceiling for everybody?

The spend controls for Claude Cowork cover both cases in-product. Spend limits are group-based, so research and marketing can each have a limit of their own. For a user in several groups, an org-wide setting determines which limit applies across that user's groups. Because the setting is org-wide, the administrator decides it once instead of person by person.

For the overall ceiling there is an org-level cap, and it overrides individual seat limits. A generous limit on one seat does not take precedence over the cap set for the organization.